**Q: I was under the impression that only a couple of Claude models read PDFs and that you have to switch the feature on. Which model do I need, and where's the toggle?**

There is no toggle, and you don't need a special model. PDF support, which lets Claude work with the text, pictures, charts and tables in a document, is available on every Claude model. It is always on in the Messages API and always on in Managed Agents as well.

Differences show up by platform instead. Amazon Bedrock, for example, accepts only base64 sources, meaning the PDF is encoded into the request itself. Microsoft Foundry requires a Hosted on Anthropic deployment for `file_id` sources, which reference files uploaded through the Files API.